Interactive connectors, which render live apps in Claude conversations, display in three ways. Inline cards are compact components embedded in the conversation, suited to quick summaries, confirmations and single actions. The side panel keeps the connector open beside the chat so it updates while the user keeps chatting, and it expands to full screen from its title bar. Fullscreen view serves complex work like data visualizations, document editing or detailed project views, with the conversation input still available. The side panel is rolling out on the web and in Claude Desktop to accounts with the new Claude experience, and isn't on Claude Mobile yet.